**Can Claude look through my company's Outlook and SharePoint, or is that an Enterprise-only thing?**

It can, and it isn't limited to Enterprise. The Microsoft 365 connector is available on every Claude plan: Free, Pro, Max, Ultra, Team, and Enterprise. Each person connects Microsoft 365 to their own Claude account, and from then on they can search across SharePoint, OneDrive, Outlook, and Teams from inside Claude.

Since you mention your company, expect some admin work first. For a work or school account, a Microsoft Entra Global Administrator has to grant a one-time consent for your tenant before anyone can connect. On Team and Enterprise plans, a Claude organization owner also has to enable the connector for the organization.